An e-bike firmware team uses Claude Platform on AWS, and its cloud administrator is drafting the IAM policy for an engineer who will switch on activity recording. She assumes that the engineer's Admin role makes extra AWS permissions unnecessary if he only clicks a switch.

The permission is required on either route to enabling the Compliance API. The IAM principal needs the `UpdateComplianceSettings` action on `Resource: "*"`.

With that in place, the engineer has two options. Holding the Admin role, he can open the Claude Console and turn on the **Compliance API** toggle on the Compliance page. He can also call Update Compliance Settings with AWS credentials.

Setup ends there, with no Compliance Access Key or Admin API key to create. Reading the Activity Feed afterward uses AWS credentials and the separate `ListComplianceActivities` IAM action.